**Q: I ran `/effort low` through the Agent SDK, and the next session had forgotten it. On my laptop's interactive Claude Code it sticks. What's different?**

Where you run the command decides whether it persists. In the Agent SDK, in a `-p` run, and in a Claude Code session attached to a remote worker, `/effort` applies to that session only. In an interactive session on your own machine, `/effort low`, `medium`, `high`, or `xhigh` is saved for the active model under the `modelSettings` key, although some interactive picks are session-only too. You don't have to guess: the message that `/effort` prints says whether the level was saved or applies to the current session alone.